Claude Code's on-demand background service, the process that `claude agents` and background sessions start, can be left running unwrapped after an administrator pushes corporate launcher settings (`CLAUDE_CODE_PROCESS_WRAPPER`, v2.1.208 or later, or `processWrapper`, v2.1.210 or later). On machines the administrator can't restart, the first session started after the push retires that leftover service automatically. The cleanup depends on a new session: a machine where nobody starts one keeps its unwrapped service until someone does. On Windows the variable is ignored, so processes there stay unwrapped regardless.